In the string `com.example/trace_id`, `com.example/` is a prefix and `trace_id` is a name. The prefix is optional, but when present it MUST consist of labels joined by dots and closed by `/`, each label opening with a letter, finishing with a letter or digit, and allowing letters, digits and `-` inside. Writing it in reverse DNS order rather than as `example.com/` is a SHOULD. A non-empty name MUST have `[a-z0-9A-Z]` at both ends, with `-`, `_`, `.` and alphanumerics permitted between. This is the format of a valid key in `_meta`, the metadata field of the Model Context Protocol (MCP) 2026-07-28.